Knowledge that stays tribal and adoption that plateaus are the outcomes Anthropic predicts when no person or team gathers and promotes the right Claude Code conventions. Such conventions include a standardized hierarchy for CLAUDE.md, the context file Claude reads automatically, or a curated collection of skills (packaged task instructions) and plugins (bundles of skills, hooks and MCP configs). Anthropic, writing on May 14, 2026 about large codebases, tied this risk to bottoms-up adoption, which it said builds enthusiasm yet can fragment unless someone centralizes what works.